**Can my UI count on the model announcing its plan before it touches a tool?**

*I was going to show the model's opening sentence as a status line while our agent runs. We're on Claude Fable 5.2.*

No, that sentence may never come. Claude Fable 5.2 might make its first tool call without saying what it's about to do. The rest of the turn can be sparse too: a long run of tool calls can pass with little user-facing text, so a status line fed only by the model's words may stay empty for a while.

This behavior appears without any code change. If you carried your prompt over from an earlier model, check how it handles keeping users informed during long turns.